**Design note: one identity provider application for terminal and console sign-in on self-hosted Claude Managed Agents**

**Goal.** Developers should use the `ant` CLI against our self-hosted Claude Managed Agents server under their own identities, by logging in through our OpenID Connect identity provider. The administrator owns the application registration and the settings change. Each developer owns the login and the step of directing `ant` to the server.

**Application.** We register one application, and it serves two purposes: terminal login uses it, and the console on the server signs people in through it too. Our provider requires the port in the redirect URI, so we register a fixed one, `http://127.0.0.1:8123/callback`. Developers match it by adding `-listen 127.0.0.1:8123` to `cma-server-admin login`.

**Settings.** The issuer entry, which is our provider's item under `auth.issuers` in the settings file, gains two fields, and the servers are restarted afterward:

```yaml
login_client_id: 0oa1b2c3d4e5f6g7h8i9
login_scopes: [openid, cma-server.access, offline_access]
```

**Scopes.** The entry's `audiences` list holds the accepted values of a token's `aud` claim. In our case, `openid` and `cma-server.access` are in `login_scopes` because the provider needs them to issue a token with an accepted `aud`.

**Token expiry.** There are two options. Developers can run `login` again whenever the token expires, or `offline_access` in `login_scopes` can have the `ant` CLI renew it. We chose renewal, which explains the third scope above.

**Profiles.** Login produces an `ant` profile called `cma-server`. Several of our developers use Claude Code, which can send their token to the Claude API if `cma-server` is the default profile. They keep some other profile as the default.